The `--debug` flag makes Claude Code show the parse error when a skill's frontmatter YAML is malformed. Frontmatter is the YAML metadata in a skill's `SKILL.md` file, including its `description`. Broken YAML doesn't stop the skill from loading: Claude Code loads the skill body with empty metadata. As a result, typing `/skill-name` still runs the skill, but Claude has no `description` to match your requests against.

```bash
claude --debug
```